**Is Claude's spreadsheet building only for invoices?**

No. Invoices are one example, and Claude can also create spreadsheet files for other records, such as expenses or project tracking. It picks features that make sense for your particular situation, so the file fits the way you work. The approach is similar whatever the records are: explain to Claude what you are tracking and what matters to you, provide the data, and ask for the spreadsheet you need. Someone logging business expenses and someone following the status of client projects can each get a file suited to that job.